At most 1,024 bytes and between 1 and 20 segments: these are the length limits on a memory's location in a memory store. The location must also begin with `/` and be in Unicode Normalization Form C. Empty segments, `.` and `..` are ruled out, as are control characters, format characters, U+2028 (line separator) and U+2029 (paragraph separator). Letter case matters. A value such as `/projects/foo/notes.md` meets these rules, which govern the required `path` argument of `anthropic_beta_bedrock_memory` in the Anthropic Terraform provider.